GitHub Issues have an optional, limited role under SEP-1850, the Model Context Protocol (MCP) process proposal created on 2025-11-20. A contributor may open one to discuss an idea early, but the authoritative text of a SEP (an MCP proposal) lives in the `seps/` directory of the specification repository. Once a pull request exists, the issue should link to the relevant file. SEP-1850 is Final and preserved as a historical record rather than updated with later changes.